Service boundaries, shared data dependencies and transaction boundaries are the three things a team must identify, through careful analysis of its current code, in order to split a monolithic application. The goal of the split is a set of microservices, each of which can be built, released and scaled on its own. Anthropic says modern development teams do this with agentic coding solutions, and its Code Modernization Playbook labels the use case architecture transformation.